**Two request shapes, one helper**

A message thread (beta) on Claude's Messages API needs one kind of request at the start and another afterward:

```json
"thread": {"type": "create"}
"thread": {"type": "continue", "previous_message_id": "<previous id>"}
```

The create request carries the full conversation, `system`, and `tools`. A continue request carries just the messages added since the last response and drops `system` and `tools`. Both need the `message-threads-2026-08-12` beta header. The piece of Anthropic's SDKs that switches from create to continue after the first turn, and adds that header each time, is the SDK thread helper.